**Annotated listing: two Claude organizations from one Terraform root module**

The configuration below uses Anthropic's Terraform provider on the Claude API to act as two identities. Every identity beyond the first gets an aliased provider block of its own, and it may belong to a different organization.

```hcl
provider "anthropic" {                                # (a)
  organization_id = var.organization_id
}

provider "anthropic" {                                # (b)
  alias           = "research"
  organization_id = var.research_organization_id
  profile         = "research"
}

module "research" {                                   # (c)
  source    = "./modules/research"
  providers = { anthropic = anthropic.research }
}
```

**(a)** names no profile, so the environment supplies the credential. In a pipeline that might be a Workload Identity Federation profile named by `ANTHROPIC_PROFILE`; on a laptop it might be the active `ant auth login` profile.

**(b)** is fixed to the profile that `ant auth login --profile research` creates. No other credential in the environment affects it.

**(c)** hands block (b) to a module. Modules take a `providers` map, while an individual resource uses the singular form, such as `provider = anthropic.research`.

Blocks (a) and (b) interact in one way worth predicting. Signing in for (b) makes `research` the active profile, and (a) then resolves to it too, except when an environment variable comes earlier in the lookup order. Because the research profile belongs to another organization than the one (a) names, the provider reports an error before it plans or applies anything. The remedy is `ant profile activate default`.

For a longer version that uses a module twice, read `managed-agents/multiple-identities` among the examples in the `anthropics/terraform-provider-anthropic` repository.